**How does the agent find out that a memory store was mounted? Nothing in my prompt mentions it, yet it knew the path.**

Claude Managed Agents told it. For each memory store attached to a session (memory stores are in public beta), the platform automatically injects a short description of the mount into the system prompt: its name, path, access level and `instructions`. You don't have to announce the store yourself.

If you want to steer how one particular session uses a store, fill in the optional `instructions` field on the `memory_store` entry in `resources[]`, for example "Past incident write-ups. Search these before proposing a fix." That text is session-specific guidance, it comes in addition to the store's own `name` and `description`, and it can be up to 4,096 characters long.